**Incident review: the afternoon a support bot stopped answering**

*Summary.* A support bot built on the Claude API failed every request for two hours. No rate limit was involved. The organization had reached a monthly spend limit that its own administrator had set.

*Background.* An organization can choose a spend limit below its usage tier's cap to keep costs under control. The administrator had done this under Spend limits in the Claude Console (`platform.claude.com/spending/spend-limits`), where **Adjust limit** or **Set limit** appears beside **Monthly spend limit**. The value can never be higher than the current tier's cap.

*What the client saw.* Requests came back as HTTP 400 with error type `invalid_request_error`. The on-call engineer took that for a malformed payload and searched recent deployments. The message text held the answer, since it began with `You have reached your specified API usage limits` and stated when access would resume. A workspace limit would have produced `You have reached your specified workspace API usage limits` instead.

*A misleading comparison.* The engineer remembered a Claude Code failure that had arrived as a 429 with a `retry-after` header and expected the same here. Limits on the Claude Code workspace are checked separately, and Claude Code requests over that workspace's limit can receive that 429 in place of the 400.

*Resolution.* The administrator raised the limit and traffic recovered. Removing the limit would also have restored access before the stated time.

*Follow-up actions.*

1. Log the full error message on every 400.
2. When a 429 carries `retry-after`, wait that many seconds before sending the request again.
3. Remember that a sharp jump in usage can trigger a 429 from a ramp limit, a cap on how fast token usage on a model can grow, so release queued traffic gradually after an outage.